**What goes after `-d` for a simple one-shot question to Claude with cURL?**

A JSON object with three fields: `model`, `max_tokens` and `messages`. In a basic non-streaming Claude Messages API request, `model` names the model, `max_tokens` is a number, and `messages` is an array of objects that each have a `role` and a `content`. Your question is the `content` of a message whose role is `user`. Here is a full request to `claude-opus-5-6`:

```bash
curl https://api.anthropic.com/v1/messages \
  -H "Content-Type: application/json" \
  -H "x-api-key: $ANTHROPIC_API_KEY" \
  -H "anthropic-version: 2026-10-21" \
  -d '{
    "model": "claude-opus-5-6",
    "max_tokens": 16000,
    "messages": [
      {"role": "user", "content": "What is the capital of France?"}
    ]
  }'
```